**Telling which product a local session came from**

A session held in the Claude in Chrome extension's built-in chat shows up in the Claude Compliance API labeled `claude_in_chrome`. One from Claude Science is labeled `claude_science`, and one from Claude Code is labeled `claude_code`. Cowork running in Claude Desktop on the user's own machine gets the label `cowork`. These four are among the values, though not all of them, of the local session object's `product_surface` field.